The Engineering plugin for Claude Cowork is a bundle of skills for postmortems, design docs, on-call handoffs and cost reviews. Two of the skills it ships with are `/tech-debt` and `/standup`. They arrive already structured to read a closed sprint cycle together with a window of time in a chat channel, and to divide the result into two kinds of content: themes for the team to discuss, and operational watch-fors, meaning items that whoever is on call should keep an eye on.